**What does CI need before it can call the WIF admin endpoints?**

*No human is around to log in during a build. I run three Claude organizations, if that matters.*

It matters: the setup is done once per organization, so you'll do it three times. For CI or other automation to manage Workload Identity Federation (WIF) through the Admin API, the organization needs a federation rule with `oauth_scope: org:admin`, targeting a service account whose `organization_role` is `admin`. A person must create that rule in the Claude Console. Giving a workload organization-admin access is meant to be a deliberate human action, and automation cannot bootstrap it for itself. After the rule exists, the build obtains its token through federation, acting as that service account.